`/portfolio-status` is a command in the `litigation-legal` plugin (anthropics/claude-for-legal) that produces rollups, meaning status summaries across the matter portfolio. By default it filters closed matters out of the active rollups. Adding the `--all` flag brings the closed matters in.

```
/portfolio-status          # closed matters filtered out
/portfolio-status --all    # closed matters included
```